**Troubleshooting: Claude Calls the Wrong Tool, or Skips the Right One**

*Symptom.* An application defines its own tools for the Claude API, each with a name, a description and an input schema. On some requests Claude picks a tool that doesn't fit, or uses none where one was expected.

*Check the count first.* How many tools does the request include? A long list can confuse the model. Remove the ones that the task doesn't need until the remaining set is focused.

*Read each description as a newcomer would.* Claude depends heavily on these descriptions to decide when a tool is appropriate and how to use it. A few terse words leave those questions open. Expand the text with detail, including a trigger condition such as "Call this when the user asks about current prices or recent events."

*Look for vague names.* A tool called `weather` names only a topic and could mean a forecast, a historical record or today's conditions. Renaming it `get_current_weather` makes its purpose specific, which is the preferred style for tool names.

*Confirm the fix by testing.* One successful request shows little. Run a range of scenarios and verify in each that Claude uses the tools correctly. For the weather tool, that range might include:

- a direct question about present conditions in a city,
- a question that mentions weather in passing and needs no lookup,
- a request that belongs to a different tool in the set.

Running the same scenarios before and after an edit shows whether the trimmed list, the fuller description or the new name changed the outcome.